**Q: How do I read this Claude API error? I don't get what the number and the two levels refer to.**

```text
messages.4: output_config.effort 'high' differs from the 'low' in effect before it; effort cannot change when thinking is disabled on this model. Use effort 'low', or enable thinking.
```

The `messages.4` prefix identifies the message that carries a per-message effort change. The first level, `high`, is what that message tried to set, and the second, `low`, is the level that applied before it. The API refused with a 400 `invalid_request_error` because thinking was off, which includes `"between_tools"` on Claude Sonnet 5.5.

Find that message and remove the change so effort stays at `low`. Alternatively, move the request to adaptive thinking: leave out `thinking` or send `{"type": "adaptive"}`.